**Q: My understanding is that the claude-for-legal privacy plugin keeps track of whether the person using it is a lawyer. Have I got that right?**

Yes. The privacy-legal plugin's cold-start interview writes a practice profile, and the template for that profile has a section called "Who's using this". It records the user's role as one of three options:

- Lawyer / legal professional
- Non-lawyer with attorney access
- Non-lawyer without attorney access

A second field, "Attorney contact", is filled in if the user is a non-lawyer, and it takes a name, a team, an outside firm or N/A. The recorded role also decides which work-product header goes on outputs such as reviews of data processing agreements: one marking is for lawyers and another is for non-lawyers.